Kofi is writing a small dashboard that shows what a research agent has been doing. His first parser loops over the HTTP reply as though it were a bare list, and it breaks at once.

The List Events endpoint of the Claude Managed Agents beta API (`GET /v1/sessions/{session_id}/events`) answers a successful request, status 200, with a JSON object. Its `data` field is the array of session event objects, and its `next_page` field is a pagination cursor, a string that points to the next batch of results:

```json
{
  "data": [
    {
      "id": "sevt_011CZkZGPp1iBcp4kaQSihUm",
      "content": [{ "text": "Where is my order #1234?", "type": "text" }],
      "type": "user.message",
      "processed_at": "2026-03-15T10:00:00Z"
    }
  ],
  "next_page": "page_MjAyNS0wNS0xNFQwMDowMDowMFo="
}
```

Kofi's fix is to iterate over `data` and keep `next_page` for the follow-up request. That field is null when no more results remain.